Evidence from a trial should cover everyone who may end up using the study intervention, with elderly and pediatric populations, women, and minorities given as examples. Because clinically relevant demographic inclusion is still hard to achieve, population characteristics have to be weighed while the trial is being planned, which also helps the trial meet its objectives. This reasoning comes from the Study Population guidance (Section 5) of the NIH/FDA protocol template bundled with the clinical-trial-protocol skill in anthropics/healthcare.